A freight-forwarding firm gives analysts a query builder with free choice of sort order, filters and start date for cloud sessions. Certain combinations bounce, and the developer wants to block them in the interface before any request goes out.

On Claude's Compliance API, `GET /v1/compliance/apps/sessions/remote` lists remote sessions, which run in the cloud. It answers an ordering problem with a 400 `invalid_request_error` in three situations, each of which the builder can validate:

1. A filter is present that the chosen `order_by` value does not allow. With `order_by=updated_at`, only the lower bound and `organization_ids[]` are permitted, and `updated_at` filters need that order.
2. `order_by=updated_at` is sent with neither `updated_at.gte` nor `updated_at.gt`.
3. Under `order_by=updated_at`, the bound on the first page lies more than 30 days back.

For older sessions, the builder should switch to the default order, `order_by=created_at`.